A cloud engineer inherits a script that relabels workspaces by calling `api.anthropic.com`. Her team uses Claude Platform on AWS, and she needs to know which address the script should target there.

On Claude Platform on AWS, the Update Workspace endpoint lives at a different host, and the AWS Region is part of the hostname:

```
POST https://aws-external-anthropic.$AWS_REGION.api.aws/v1/organizations/workspaces/$WORKSPACE_ID
```

The path after the host, `/v1/organizations/workspaces/{workspace_id}`, matches the one used on the Claude API. She sets `AWS_REGION` to her Region and `WORKSPACE_ID` to the Workspace being changed, then replaces `api.anthropic.com` with `aws-external-anthropic.$AWS_REGION.api.aws`.

Changing the address is only one part of the port. The example request for Claude Platform on AWS also uses AWS SigV4 signing in place of an `Authorization: Bearer` header, and it adds the header `anthropic-workspace-id: $ANTHROPIC_AWS_WORKSPACE_ID`.